`googleauth`, `aws-sdk-core` and `aws-sdk-bedrockruntime` are gems that the Anthropic Ruby SDK's cloud platform clients require in addition to `anthropic`. The `googleauth` gem is needed by `Anthropic::VertexClient` and by the beta `Anthropic::GoogleCloudClient`, the clients for Claude Models on Google Cloud. The `aws-sdk-core` gem is needed by `Anthropic::BedrockMantleClient` and by the beta `Anthropic::AWSClient` for Claude Platform on AWS. The `aws-sdk-bedrockruntime` gem is needed by `Anthropic::BedrockClient`.